**Q: Is there a small worked sample where Claude calls a tool, considers the result, and only then decides what to call next? My manager wants to see one before we commit.**

Yes. Anthropic's example "Build an agent that thinks across tool calls" builds a small inventory agent on Claude Platform. It pairs thinking (Claude reasoning through a problem before it answers) with tool use, so the agent reasons between one tool call and the next and keeps that reasoning from turn to turn.

When you adapt it, send each assistant turn back exactly as it came, including `thinking` and `redacted_thinking` blocks. The Claude API returns a 400 `invalid_request_error` if a thinking block was edited, reordered, or dropped from a run of blocks. With adaptive thinking, Claude skips thinking on requests it can answer directly, so some responses will contain no thinking block.